Nadia is a freelance bookkeeper whose clients include a dental practice, two cafés, and a law office, and she would like more of each. The lead-finder skill in Anthropic's Small Business plugin keeps a table of where lists of companies live in each industry, for web research when Apollo is not connected. Three rows match her work. Healthcare searches go to state provider directories, practice association lists, and facility licensing records. Restaurant and retail searches go to health inspection databases, delivery platform listings, and mall and district directories. Professional services searches go to bar and CPA association directories and to industry award lists. Following that table, prospects like her dental client, her cafés, and her law office would each come from a different set of records.